Higher cost and latency on one turn are expected right after a conversation is routed from Claude Fable 5.2 to Claude Opus 5.5. The request goes through with text and tool calls intact, but later turns run without Fable's reasoning. The API removes Claude Fable 5.2's thinking blocks before Claude Opus 5.5 receives them, since that model can't read them, and the removed blocks aren't billed. The reverse switch has no such loss, as Claude Fable 5.2 can read thinking blocks from Claude Opus 5.5.